**Session events as the record of a tool call**

A Claude Managed Agents session keeps a history of events. The agent's request for a custom tool, one that the client's code runs, is an `agent.custom_tool_use` event. An approval or refusal is a `user.tool_confirmation`, and the tool's output is a `user.custom_tool_result`. The TypeScript reference custom tool loop, which uses the SDK's `client.beta` namespace, derives the state of each call from these events. Four behaviors follow from that design.

Recovery is the first. Since the session holds the events, the loop can reconnect when a stream drops, and a new process can resume after a restart.

The second concerns startup. The loop reads the history as it begins and finishes immediately when the most recent turn has already ended, so the client sends its `user.message` beforehand. The simpler streaming loop works the other way round and opens its stream before the message goes out.

Repeated execution is the third. If the process dies while a tool is running, the restarted loop runs that tool again. A tool that adds a row to a table, for instance, could add it twice unless it was written to tolerate a second run, so every custom tool has to be safe to repeat.

Last, the first processed `user.tool_confirmation` for a call is the decision, and the loop disregards who sent it. An answer from an earlier run of the same process counts, as does one from a different client. The same rule carries a risk: a script able to use an API key, a Claude API access token or a self-hosted worker's cloud credentials can approve its own call. Keep those credentials where the script cannot reach them.